**Five mistakes to avoid with `NewToolRunner` (Go SDK, Claude Managed Agents beta)**

The session tool runner executes allowed custom tool calls for a session, posts their results and reconnects. It runs beside an event loop that the application writes. A correct setup, where `runCtx` is a cancellable context shared with that loop, looks like this:

```go
runner := client.Beta.Sessions.Events.NewToolRunner(runCtx, session.ID, anthropic.SessionToolRunnerOptions{
    Tools:   []anthropic.BetaTool{runTests},
    MaxIdle: anthropic.Ptr(time.Duration(0)),
})
defer runner.Close()
for _, err := range runner.All() {
    if err != nil && !errors.Is(err, anthropic.ErrSessionTerminated) {
        panic(err)
    }
}
```

**Staying on an old SDK.** An older runner can run a call that was denied. Upgrade to the latest release first.

**Leaving execution code in the event loop, or stripping too much.** The loop still sends the `user.message`, shows the agent's messages and answers calls paused as `ask`. Running the custom tool is the one job it hands over.

**Constructing the runner and walking away.** Calling `NewToolRunner` with its context, session ID and options returns a runner. Ranging over `runner.All()` drives it, and `defer runner.Close()` releases it.

**Getting the options wrong.** Entries in `Tools` are `anthropic.BetaTool` values from `toolrunner.NewBetaToolFromJSONSchema`, named as they are on the agent. `MaxIdle` expects a pointer, and `anthropic.Ptr(time.Duration(0))` disables the idle timeout.

**Treating all errors alike.** Panicking on everything turns `anthropic.ErrSessionTerminated` into a crash, and ignoring everything hides real failures. Filter that one error with `errors.Is` and handle the rest.